The Cloze MCP Server has seven project tools: `project_add`, `project_change`, `project_count`, `project_find`, `project_find_steps`, `project_tags` and `project_views`. Their names mirror the server's seven person tools, which use the prefix `person_` with the same endings, so `project_add` pairs with `person_add` and `project_views` pairs with `person_views`. The server is offered through the Cloze MCP listing in the Claude Marketplace.